`mcp.allowed_hostnames` is where a self-hosted Claude Managed Agents server finds the hosts on which it may reach token endpoints, both those refreshing `mcp_oauth` vault credentials and those named by the OAuth authorization servers that you list for workload authorization grants. Related destinations also need your approval: the server connects to the MCP servers you allow, the authorization servers you list, and the Git hosts you allow for repositories that sessions use.